**`privileged` and `null` in a stricter plugin inventory**

`privileged` and `null` (unclassified) are `reach` readings that the baseline `remote` test in a Claude Enterprise Plugins API security job does not flag. A stricter job picks them up by flagging every `reach` other than `contained`, which also covers any value added later. A second optional test flags plugins whose `content_scan` or `content_scan.assessment` is `null`, meaning no completed scan is reported. Use one or both, and expect that the second can flag every plugin where content scanning is off.